**Internal-only ingress without a load balancer for Claude apps gateway**

Internal-only ingress with no load balancer is one way to run Claude apps gateway on Cloud Run. You deploy with `--ingress=internal` and leave `listen.public_url` as the service's `*.run.app` URL. It works only when your network team already operates three things:

* a Private Service Connect endpoint for Google APIs
* a Cloud DNS private zone that resolves `*.run.app` to that endpoint
* on-premises routing to the endpoint